**Questions a new teammate asks about Claude Managed Agents in Python**

*Is there a separate package for Managed Agents?* The package to install is `anthropic`, with `pip install anthropic`. The Managed Agents calls sit under the client's `beta` namespace: `client.beta.environments.create` makes an environment, `client.beta.agents.create` makes an agent, and `client.beta.sessions.create` starts a session.

*Where do I put my API key?* For local development, keep it out of the code and build the client with no arguments:

```python
import anthropic

client = anthropic.Anthropic()
```

This client resolves credentials from the environment: the `ANTHROPIC_API_KEY` variable, the `ANTHROPIC_AUTH_TOKEN` variable, or a profile from `ant auth login`. The explicit form, `anthropic.Anthropic(api_key="your-api-key")`, is meant only for cases where a specific key has to be injected.

*Should my code make a fresh agent each time a user asks for something?* No. An agent is a persistent, versioned object that many sessions reuse. It is created once, the ID that `agents.create` returns is stored, and each later `sessions.create` call receives that ID. A call to `agents.create` does not belong in the request path.

*Then who creates the agent?* The recommended arrangement is to describe agents and environments in files kept under version control and to sync those files with the CLI command `ant apply`. Creating and updating these definitions is the control plane, and the CLI owns it. Running sessions with the stored agent ID is the data plane, and application code owns that.

*What if our system has to provision agents from Python?* Programmatic creation is available through `client.beta.agents.create`. In production that call goes in a setup step, and the code that serves requests still works from the saved ID.